# How to save guidelines with the Brand Voice guideline-generation skill

Brand Voice is a Tribe AI plugin for Claude Cowork, kept in Anthropic's knowledge-work-plugins GitHub repository. Its guideline-generation skill builds brand voice guidelines from documents, transcripts, discovery reports or direct user input. Step 8 of the skill's workflow, "Save for Future Sessions", gives Claude a procedure for keeping the result.

1. **Find the working folder.** Resolve the save path against the user's working folder, not against the agent's current working directory. The two can differ, especially in Cowork, where plugins run from a plugin cache directory. Confirm the working folder path before writing anything.
2. **Look for an earlier file.** The default location is `.claude/brand-voice-guidelines.md` inside the working folder. Check whether guidelines already exist there.
3. **Archive what is there.** Rename an existing file to `brand-voice-guidelines-YYYY-MM-DD.md`, filling in today's date and leaving it in the same directory.
4. **Write the new file.** Save the new guidelines to `.claude/brand-voice-guidelines.md` inside the working folder.
5. **Report the location.** Give the user the full absolute path, using the message that the skill supplies:

```
Guidelines saved to `<full-path>`. `/brand-voice:enforce-voice` will find them automatically in future sessions.
```

The command named in that message, `/brand-voice:enforce-voice`, is the one that the plugin offers for creating content with the guidelines. Because archiving comes before writing, the previous version survives under its dated name while the current guidelines take the default name.